**Going past 15 retries in Claude Code**

The cap of 15 on `CLAUDE_CODE_MAX_RETRIES` could be lifted in Claude Code starting with version 2.1.199, which was released on July 2, 2026. The same mechanism also moved the default number of retries up to 300 for transient errors unrelated to capacity. Both changes were tied to one variable, `CLAUDE_CODE_RETRY_WATCHDOG`.